The previewed event's `id` ties together all parts of a Claude Managed Agents live preview (text streamed during generation). It appears as `event_start.event.id`, as `event_id` on every `event_delta`, and as `id` on the final buffered event, with the same value in all three places. A client creates an empty entry on `event_start`, then appends each `delta.content.text` under `(event_id, delta.index)`. In Python, over parsed JSON events:

```python
if event["type"] == "event_start":
    previews[event["event"]["id"]] = {}
elif event["type"] == "event_delta":
    entry = previews[event["event_id"]]
    i = event["delta"]["index"]
    entry[i] = entry.get(i, "") + event["delta"]["content"]["text"]
```